A skill saved from a recording in Cowork in Claude for Mac appears in the user's skills list and works like any other skill. The user can edit it, share it, and delete it on the same terms that apply to other skills. Such a skill comes from a demonstration that Claude reviews and turns into a proposal, a feature available on the Pro, Max, Ultra, and Team plans.